The DPA checklist in the compliance-check skill of Anthropic's legal plugin includes three conditional checks on international transfers in a Data Processing Agreement. A transfer impact assessment should be completed if data goes to countries without adequacy decisions. Supplementary measures, whether technical, organizational or contractual, should address the gaps that assessment identifies. If UK personal data is in scope, the UK International Data Transfer Addendum should be included. The skill assists legal workflows and does not provide legal advice.